**Our team tracks the current MCP Inspector on `main`. It stays there alongside V2, right?**

That isn't the plan. The Inspector V2 Working Group charter sets the end of Q2 as the target for two linked changes to the existing Inspector in `modelcontextprotocol/inspector`: it moves from `main` to the `v1.x` branch, and it is officially deprecated. The `v1.x` branch is a maintenance branch. If you need to keep following the existing code after that move, `v1.x` is where to look. The replacement is the new Inspector family of Web, CLI and TUI (terminal UI) front-ends, which the charter aims to have published and generally available by that same end-of-Q2 deadline.